**`order_by` on List User Activity**

`order_by` sets the sort field for the Claude API's List User Activity endpoint (Claude Enterprise plan), and its default is `email_address`. It also accepts `last_activity_date`, `web_search_count` and selected metrics under `chat_metrics`, `chat_cowork_unified_metrics`, `claude_code_metrics.core_metrics`, `cowork_metrics`, `design_metrics` and `office_metrics`, where the last covers `excel`, `outlook`, `powerpoint` and `word`. One example is `chat_metrics.message_count`. An unsupported value returns 400, and so does combining `order_by` with `group_by[]`.

```http
GET /v1/organizations/analytics/users?order_by=chat_metrics.message_count
```